A Description prompt, in the "Differentiated materials challenge" exercise of Claude Academy's "AI Fluency for K-12 Educators" course, is the request a teacher drafts to get instructional material from an AI tool. It names four things: the standard or learning target the material supports, the range of learners in the room, at least one specific accommodation need, and what students will do with the material.